The DocSend connector for Claude gives Claude the ability to work with five kinds of Dropbox DocSend material belonging to the user: Spaces, content, links, permissions and engagement data. According to its Claude marketplace listing, this applies to what the user has authorized, and the connector respects the access controls that the user already has in place.